**I keep seeing Claude called a "thinking partner." Is that just another way of saying it answers questions well?**

No, the phrase means something different. In its November 20, 2025 article "What's new in Claude: Turning Claude into your thinking partner," Anthropic wrote that Claude "isn't just answering questions but staying with you through the messy process of thinking and building." The reasoning Anthropic gave was about how good work gets made: it doesn't happen all at once, but begins as a rough idea and then takes shape through conversation, iteration and building. A thinking partner, in that sense, stays involved across the whole process rather than handing over a single reply.